**My `execute` override on the TypeScript computer toolset has `name` and `input` typed as `any`. Does the SDK export something stricter?**

It exports a type for each. On `BetaAbstractComputerToolset20260801`, the beta computer use class in the Claude TypeScript SDK, an `execute` override types `name` as `BetaComputerMemberName` and `input` as `BetaComputerMemberInput`. Both come from `@anthropic-ai/sdk/resources/beta`:

```typescript
import type {
  BetaComputerMemberInput,
  BetaComputerMemberName
} from "@anthropic-ai/sdk/resources/beta";
```

Keep one side effect in mind. A class that overrides `execute` counts as implementing `type`, `key`, and `hold_key`, so its constructor raises a configuration error unless you pass a `confirm` callable or turn those tools off with `configs`.